`createReevaluation` is the TRES Finance mutation that the tres-cost-basis skill for Claude Code uses to add reevaluations, which adjust the fair market value of inventory lots. It takes a list of `ReevaluationObjectType` objects, each with `unitPrice`, `timestamp`, `assetClassId`, `currency` and `isImpairment`, and it returns `reevaluationIds`. With `isImpairment: false` the entry is a standard mark-to-market reevaluation, and with `isImpairment: true` it is an impairment write-down.

```graphql
mutation CreateReevaluation($reevaluations: [ReevaluationObjectType]!) {
  createReevaluation(reevaluations: $reevaluations) {
    reevaluationIds
  }
}
```